**Where Claude's web fetch tool runs**

The web fetch tool lets Claude retrieve the full content of specified webpages and PDF documents. Developers reach it through two APIs: the Messages API, where a `web_fetch` tool is added to the request's `tools`, and Managed Agents, where it belongs to the agent toolset and is on by default once that toolset is added.

Three platforms offer both routes. On the Claude API, Claude Platform on AWS and Claude Models on Google Cloud (Anthropic managed), web fetch is available for all models, whether the call comes through the Messages API or through Managed Agents.

Microsoft Foundry is narrower. The Messages API is the only API listed for web fetch there. It covers all models on both kinds of Foundry deployment: those hosted on Azure and those hosted on Anthropic.

The hosting choice determines which tool versions work:

| Foundry hosting | API | Models | Web fetch versions |
| --- | --- | --- | --- |
| Azure | Messages API | All | `web_fetch_20250910` only |
| Anthropic | Messages API | All | All versions |

`web_fetch_20250910` is the basic version. An Azure-hosted deployment therefore has no dynamic filtering, no response inclusion and no cache bypass. Dynamic filtering is the feature in which Claude writes and runs code to filter fetched content before it reaches the context window, and it is available with Claude 4.6 and later models and Claude Mythos Preview. A deployment hosted on Anthropic can also use the newer versions: `web_fetch_20260209`, `web_fetch_20260309` and `web_fetch_20260318`.